**Q: Which tools in the Yardi Matrix plugin for Claude deal with finding properties and getting details about them?**

The plugin's Claude marketplace listing includes six tools of this kind:

```
get_property_ids
search_properties
search_by_owner
fetch_property_unit_mix
fetch_property_demographics
fetch_financial_forecast
```

The first three names refer to property IDs, property search and search by owner. The three that begin with `fetch_` refer to unit mix, demographics and a financial forecast. The listing does not document each tool individually, but its description of Yardi Matrix says that users can search properties by location, owner or risk profile.